**Q: An employee left, so I removed them from our Claude organization and signed them out of Claude Desktop. Their Cowork data is gone from the laptop now, correct?**

No, it is still there. Cowork (local mode) stores task data on the member's computer, and neither removing the member from your organization nor signing out of Claude Desktop deletes it. The automatic cleanup under the HIPAA configuration won't take care of it either, because that check only runs while the member who owns the tasks is signed in.

To remove all of the Cowork data when you offboard a member, you can wipe the computer with your device management tool. Securing and deleting the data on each computer is your organization's responsibility.